A product designer at a fitness-coaching company wants members to recognize the company's workout planner quickly among other apps in Claude. She asks the developer whether any of their branding can show up where people launch it.

The planner is an MCP App on a remote connector, with a tool marked as a global entry point so that Claude can list it on the Artifacts page. For such an app, the developer can declare an icon. Claude can show that icon in two places: on the app's tile on the Artifacts page, and over the open view, which is the rendered instance of the app's UI.

Members see the tile only where entry points are available: a Verified or custom connector, an organization with access, and the unified Claude experience that combines chat and Cowork.